**Discover queries in the Sentry REST API**

Discover, also labelled Explore in Sentry's UI, is the feature for cross-project event queries in which the caller picks the columns. The API reference in the `sentry-api` skill of Anthropic's claude-tag-plugins repository lists three endpoints for it, each under an organization slug `{org}`.

The main query is `GET /api/0/organizations/{org}/events/`. Its `field` parameter is repeatable and selects columns such as `title`, `count()` or `p95(transaction.duration)`. It also accepts `query`, `sort`, `per_page`, `project`, `environment`, a time filter and `dataset`. The dataset values are `errors`, `logs`, `profile_functions`, `spans`, `tracemetrics` and `uptime_results`; `transactions` and `discover` are legacy.

```
GET /api/0/organizations/acme/events/?field=title&field=count()&dataset=errors&statsPeriod=24h
```

For values over time, `GET /api/0/organizations/{org}/events-stats/` takes the same parameters plus `interval` and `yAxis`, a repeatable aggregate. When only a total is needed, `GET /api/0/organizations/{org}/events-meta/` answers with `{"count": N}` for the matching events.

The time window is set in one of two ways, never both. `statsPeriod` is relative, with values such as `1h`, `24h`, `14d` and `90d`, and `start`/`end` takes ISO-8601 timestamps. Most Sentry endpoints default to 14 days. A range longer than the cap on `statsPeriod` is reached by switching to `start`/`end`.

List results are paged by cursor: every list endpoint in the API returns a `Link` response header. The skill's reference says to follow the `rel="next"` URL from that header verbatim instead of constructing cursors by hand.